**Questions and answers about AI Fluency for Scientists (beta)**

*Are the lessons in this Claude Academy course long?*
No. A lesson takes between 2 and 7 minutes, and most lessons are hands-on exercises done in Claude.

*Does getting AI help with sensitive data mean sharing it?*
One of the course's three stated outcomes is getting help analyzing sensitive data without sharing the data.

*How does the course handle checking an AI's output?*
The other two outcomes concern this. Learners practice asking for answers they can check, with the code, the assumptions and the sources shown. They also learn to hand off a whole workflow and test whether the result can be trusted.

*Why move beyond chat at all?*
A chat needs you to direct each step, which means the AI saves time only while you are there. The part called "Learn to work agentically" shows how to hand over an entire workflow and judge its result. You finish it with a tested skill that performs part of your work your way, and an agent that reports on your field each week.

*Is the decision about what to delegate made once?*
It is meant to be revised. The lesson "Come up with starting use cases for AI" closes with this takeaway: know which work you want AI to help with and which you will keep, put it in writing, and update it as you learn more.

*What does the course say about AI changing quickly?*
"Find the edge of Claude's evolving capabilities" starts from the rapid advance of AI capabilities. It asks scientists to stay adaptive, keep an experimental mindset and think bigger. Its results are a first-hand sense of how far AI can go today and a more ambitious version of one of your own ideas.